**Turning caching on is a manual step**

Sending identical content to Claude on Amazon Bedrock twice does not by itself make the second request cheaper or faster, because prompt caching is off until the developer asks for it. To have Claude store its work for reuse, the request has to mark how much content should be cached. That marker, inserted manually, is the cache point, shown here as a Python dictionary:

```python
{"cachePoint": {"type": "default"}}
```

Without one, nothing in the request is cached.